A catch-all `except` block in the Python test script for a Claude-powered food truck finder records a score of zero whenever anything throws. After a maps lookup failed, those cases stayed at zero through every rerun.

Evals in the `/claude-api build-eval` layout send such attempts to a sidecar file, `errors.jsonl`. It takes API errors that persist after retries, tool exceptions, hits on the wall-clock ceiling (the limit on total case time), grader crashes and served-model mismatches. Each failed attempt gets one line with its failure class, its retry count, and `model` and `usage` if the call completed.

None of these belong in `results.jsonl`. Resume skips any `(case, rep)` key, meaning a case and repetition number, that already has a row there. An error row would be skipped forever, and plumbing trouble would be scored as a model failure.